Headless sessions of Claude Code, such as those run with `-p` or the Agent SDK, gained two commands in release 2.1.260. The first addition made `/reload-plugins` available there, which puts it in the command lists of Claude Code Desktop and the SDK. The second addition, which covers the desktop app and Remote Control among these sessions, was a text form of the advisor command, typed as `/advisor`, `/advisor <model>` or `/advisor off`.